# Briefing: how StockPilot's reorder policy handles a run with many at-risk SKUs

**Subject.** The reorder-policy skill for StockPilot, the workshop inventory agent in Anthropic's `anthropics/cwc-workshops` repository, includes instructions for tasks in which many SKUs (product items) are at risk at once.

**Basic test.** The skill's first rule is to reorder when `on_hand < reorder_point`. For a SKU with `on_hand ≥ reorder_point`, the answer is "no reorder needed", and the decision ends at that point.

**Order of work.** Claude is told to sort by tier first, then by days of cover (how long current stock lasts at the average daily sales rate) in ascending order within each tier:

1. Stockouts, meaning `on_hand = 0` at any warehouse, always come first.
2. Next are SKUs that will stock out before a purchase order (PO) arrives, where `days_of_cover < lead_time_days`. These are expedited or transferred.
3. High-velocity items follow, defined as top-100 sellers below their reorder point.
4. Routine replenishment covers everything else below reorder point.
5. SKUs trending toward reorder are noted only, and no action is taken on them.

**Spending controls.** Placing more than five POs in a single task obliges Claude to finish with one line giving the total committed spend. Each individual PO above $10,000 must include a one-line rationale that ops can copy into the ERP (enterprise resource planning system). The skill also forbids a second PO for a SKU whose need is already covered by an open one.

**Unfinished work.** When one pass cannot action every SKU, the skill asks for three things in the report: the number handled, the number remaining, and the IDs of the remaining SKUs so that the next run picks them up.